A manager at a chip-verification startup asks for measured numbers before approving any limit on the model that reviews the agent's proof strategy.

For the Claude advisor tool (beta, header `advisor-tool-2026-03-01`), in which an executor model consults a stronger advisor model, Anthropic tested the tool definition's `max_tokens` on a hard reasoning benchmark with n = 40 per configuration:

| `max_tokens` | Mean advisor output tokens | Calls truncated |
| --- | --- | --- |
| unset | ~4,200 to 5,900 | n/a |
| 2048 | ~630 to 840 | ~0% |
| 1024 | ~370 to 480 | ~10% |

The minimum setting, 1024, shrank output roughly 10x but cut off about one call in ten. The 2048 setting shrank it roughly 7x and truncated almost nothing. At this sample size, accuracy differences among the three configurations were within noise. The developer can show the manager the table, then validate these settings on the startup's own tasks.